A developer at a clinical research company has wired Claude Code to a database tool that she configured on her own machine. Nobody had to approve it, it runs locally, and so she plans to query patient records through it. Her Claude Enterprise organization has applied the HIPAA configuration, the setting that brings Claude Code (local mode) and Cowork (local mode) under its Business Associate Agreement (BAA) with Anthropic.

What she set up is a local MCP server, one that a member configures on their own computer to connect Claude to another tool. Under the HIPAA configuration, local MCP servers are available without Owner action unless managed settings or the Claude Desktop policy turn them off. Being available doesn't make them covered: the BAA doesn't cover local MCP servers, so she must keep protected health information (PHI) out of hers. Owners should tell members this directly.